**Spotting new-experience projects and their sessions in the Compliance API**

*How do I tell which projects belong to the new projects experience, and how do I list sessions for a few specific ones?*

Since November 30, 2026, Claude's Compliance API has covered the new projects experience, which is in beta for Claude Enterprise organizations. The project endpoints give you two markers: these projects have `is_coordinated` set to `true`, and their IDs begin with `chan_`. Their sessions come back from the remote session endpoints.

To narrow the remote session list, use the `project_ids[]` filter, which returns the sessions of the projects you name. It takes only the IDs of new-experience projects, so pass it `chan_` IDs.